Donovan Mwale, an admin at a logistics company, gets a request from leadership to stop Claude everywhere in Slack while the team rethinks how it uses the tool. That means channels and private chats alike. He first reaches for **Respond in channels**, the Team plan switch on the **Slack** page, but that leaves one-to-one direct messages from members with connected Claude accounts running.

The control that covers the whole organization is **Enable Claude Tag in Slack**. Claude Tag is Claude's Slack integration, and this switch is at the very top of its admin settings at `claude.ai/admin-settings/claude-tag`. Donovan turns it off there. Claude then goes silent in channels, and direct messages are turned off as well.